**The `Skills` line in `claude plugin details`**

`Skills` in the component inventory of `claude plugin details` covers more than skills: a Claude Code plugin's commands are counted there too. The inventory is the list of what Claude Code found in the plugin. For an example plugin named `formatter`, which has two skills and one command called `format-all`, the line reads:

```text
Skills (3)  format-all, format-code, lint-fix
```

The count of three is the two skills plus the command.